A support team manager, Idris, is tired of onboarding each new hire by walking them through linking a personal Claude account in Slack. Answers also vary depending on who asks, since Claude uses that person's connectors.

That was how the earlier Claude in Slack (Legacy) worked: each user linked their own claude.ai account, Claude answered as that person with their connectors, and every user did the setup individually. Claude Tag (New) fits what Idris wants. It gives the team one agent identity with org-level service credentials. An Owner sets it up once, and an admin decides what Claude can reach in each channel. The shared identity covers channels; one-to-one DMs still run on each user's own claude.ai account. Claude Tag starts with no access, so its connections have to be configured.